Running a Claude Security whole-repository scan weekly, or on demand, takes a workflow separate from the pull request one. The sample has two triggers: `schedule` with cron `"23 4 * * 1"` (Mondays, 04:23 UTC, default branch) and `workflow_dispatch` for manual runs on a chosen branch. Its only permission is `contents: read`. The job uses `ubuntu-24.04`, since nothing but GitHub-hosted Linux runners works, and sets `timeout-minutes: 360`. It is called `claude-security-scheduled`, a name kept distinct from the pull request job's, and the file is `.github/workflows/claude-security-scheduled.yml`.